# How to Manage a Claude API Federation Rule from Creation to Archive

These steps use the Claude API's beta organization endpoints for federation rules, part of workload identity federation (WIF). In the paths below, `{federation_rule_id}` stands for the ID of one rule.

**1. Get a token.** Each call needs an OAuth access token with the `org:admin` scope. One way to obtain it is this command:

```
ant auth login --scope org:admin
```

The other way is through a workload identity federation rule. Admin API keys cannot take the token's place.

**2. Create the rule.** Send a `POST` to the collection path:

```
POST /v1/organizations/federation_rules
```

**3. List the rules.** The path stays the same and the method becomes `GET`:

```
GET /v1/organizations/federation_rules
```

**4. Read a single rule.** Add the rule's ID to the path:

```
GET /v1/organizations/federation_rules/{federation_rule_id}
```

**5. Change the rule.** Update Federation Rule shares its path with Get Federation Rule, and its method is `POST`:

```
POST /v1/organizations/federation_rules/{federation_rule_id}
```

**6. Archive the rule.** Archiving is also a `POST`, sent to the rule's path with `/archive` appended:

```
POST /v1/organizations/federation_rules/{federation_rule_id}/archive
```

Three of these calls use `POST`, and the path decides what happens. With no ID the request creates a rule, with an ID it updates that rule, and with an ID followed by `/archive` it archives the rule. The `org:admin` scope from step 1 applies to the two `GET` calls as much as to the three `POST` calls.